A developer comparing several versions of a Claude app in a `/claude-api build-eval` report will want each one to carry a readable name. Renaming `v2` to something more descriptive backfires: the report builder accepts only `baseline` or `v<N>` and drops anything else without an error. The working approach leaves the directory as `v2` and writes the name at the top of that variant's `change.md`, whose first line that is not a heading becomes the one-line description.